A community center director has an English sign-up sheet that people fill in on screen, and many of the neighborhood's residents prefer Spanish. He dreads rebuilding every field and menu just to change the wording.

Claude can tailor an interactive PDF form to different audiences. It can translate the form, customize it for different user groups, or modify it for a specific event. For the language version, he continues the conversation with:

```
Create a Spanish version of this registration form, translating all labels and dropdown options while keeping the same structure and design.
```

The same approach covers his other needs: a variant customized for the seniors' group, or one modified for the center's summer fair, each requested in a follow-up prompt.